**Q: The line numbers in my editor are a blur in downscaled screenshots. Can Claude Opus 5.5 still read them through the computer use toolset?**

Yes, through the `zoom` member of `computer_toolset_20260801`, which captures one region of the display at full resolution. Claude uses it when asked about small text or specific interface elements that aren't legible at the screenshot's default resolution. Line numbers are a typical case, along with file names in a sidebar, tab titles, status-bar text and button labels.

How you ask matters. If Opus 5.5 isn't zooming when you expect, point at a specific region or element instead of the whole screen. "Which line number is highlighted in the editor's left margin?" gives it a target, while "describe the screen" does not.